The `retrieve` method on `claude_tag.bundles.repositories` in the Python SDK fetches a Claude Tag Bundle's GitHub repositories. Pass the Bundle's `capp_` ID, and a single request brings back the write access list together with the read-only list. It belongs to the Claude Tag API, a beta for Claude Enterprise organizations only. This code prints the write access list:

```python
client = anthropic.Anthropic()

result = client.beta.organization.claude_tag.bundles.repositories.retrieve(
    "capp_011CZkZjLP1cWxj5EtMmdgbq"
)

for repository in result.repositories:
    print(repository)
```